**Q: Claude Code shows `▸ plugin panel hidden · ctrl+x ctrl+a or click to show` above my prompt, and my mod's buttons are gone. What happened?**

The band, the area above the prompt where mods draw, is collapsed. In the terminal, a collapsed band hides everything mods draw there and shows that one dim row, which names the expand keys as you have them bound. Press those keys to expand it, or click the row in fullscreen rendering.

Until you expand it, nothing presses a button in the band, and Ctrl+X then Tab, which normally moves keyboard focus to a mod's interface, skips it. If the band had keyboard focus at the moment it was collapsed, the focus went back to the prompt.